Lena built her own MCP server by hand with `mcp.server.Server` for a recipe-planning app. It offers resources and prompts as well as tools, and she wants to run it inside her agent's process with the Claude Agent SDK for Python without trimming it down or wrapping its results.

Version 0.2.140 of the SDK changed how in-process MCP servers are served. Earlier releases used hand-rolled JSON-RPC dispatch; this release switched to the `mcp` package's own in-memory transport. As a result, hand-built `mcp.server.Server` instances work at full fidelity: resources, prompts and all result content types reach the CLI verbatim. Lena upgrades to 0.2.140 or later and keeps her server as she wrote it. That release also widened the `mcp` dependency to `mcp>=1.23.0,<3.0.0`, so her server can use either mcp 1.x from 1.23.0 onward or mcp 2.x.